**Q: Is there an infrastructure-as-code story for Claude Managed Agents, or do I hand-roll setup scripts?**

There is one, and it's the recommended approach. Define your agents and environments as files, keep those files in version control, and sync them to the platform with `ant`, the Anthropic CLI:

```
ant apply
```

An agent is the persisted configuration holding the model, system prompt and tools. An environment is the template used to provision the container where the agent's tools execute. Both are relatively static resources, which suits a file-based workflow.

You can run the sync by hand or from CI. Sessions are outside this workflow: they're dynamic, so your application creates and drives them through the SDK.